**After a Claude Code update on Windows, my `.local\bin` folder has no `claude.exe`, only an odd file starting with `claude.exe.old.` and a string of digits. Is that leftover junk?**

Keep it, because that file is your backup. This state arises when an update fails twice: it can't move the new version into place, and then it can't put the old one back. `%USERPROFILE%\.local\bin` ends up without `claude.exe` but retains a backup whose name is `claude.exe.old.` plus a numeric timestamp. Renaming the newest backup to `claude.exe` restores Claude Code.

The version matters if you find no backup at all. Before v2.1.281, Claude Code could delete the backup while `claude.exe` was still missing, and with no backup file the fix is to reinstall.